The customer's own folders serve two purposes in a customer-held Google Cloud Storage bucket under Enterprise Frontier Safeguards (EFS) on Claude Platform. During verification, the customer checks them for the new objects that follow the platform company's test requests. Later, if a Safety Case comes up, the customer answers it there with a response file.